The team behind an invoice-reading product wants to script how its Cloud Run worker gains Claude API access, and an engineer needs a complete definition to adapt.

What he needs is a federation rule for Workload Identity Federation (WIF), the Claude Platform feature that exchanges a Google-signed identity token for a short-lived access token. The rule binds a Google service account to an Anthropic one:

```json
{
  "name": "gcp-inference-worker",
  "issuer_id": "fdis_...",
  "match": {
    "audience": "https://api.anthropic.com",
    "claims": {
      "sub": "104892101234567890123",
      "email": "inference-worker@my-project.iam.gserviceaccount.com"
    }
  },
  "target": {
    "type": "service_account",
    "service_account_id": "svac_..."
  },
  "workspace_id": "wrkspc_...",
  "oauth_scope": "workspace:developer",
  "token_lifetime_seconds": 600
}
```

Here `issuer_id` refers to the registered Google issuer. The `match` block holds the audience requested from the metadata server, the account's numeric unique ID (`sub`), and its address (`email`). The `target` names the Anthropic service account. These values go into the Claude Console wizard or to the Admin API.